**Schema field descriptions**

Field descriptions in the extraction schema do double duty in the Claude Cookbook guide "Content policy enforcement with Claude". At runtime they are the instructions Claude follows when extracting typed fields from a piece of content. At compile time they are what the compiler, the Claude stage that converts policy into rules, reads to decide which field a policy clause maps to. The guide's advice is to write each one as if briefing a careful reviewer.